**With the `k12-lesson-differentiation` skill, what happens if my science lesson file won't open or my link is dead?**

Claude is instructed to tell you clearly and never to silently fabricate a lesson. For an unreadable upload (Scenario B), it asks you to re-share. For a URL fetch that fails or returns unusable content (Scenario B2), it asks you to paste the text or upload the file.

In both scenarios, this skill from anthropics/k12-teacher-skills has Claude read the file or fetch the URL first. Claude then confirms the grade level, the Performance Expectation (PE), the anchoring phenomenon, the lesson structure and phases, and which science and engineering practices (SEPs) and crosscutting concepts (CCCs) are foregrounded.